An `input_tokens_per_minute` limit on a Claude API workspace counts every input token, including cache reads. For that reason it can reject requests that read mostly from the cache while the organization's limit still has room. On current models the organization's input-token limit usually has the `input_tokens_per_minute_cache_aware` type, which does not count cache reads, so the two limits can count the same requests differently.